**Were the MCP tool-scopes and fine-grained authz efforts abandoned? Both Discord channels are locked.**

Neither was abandoned. Both were active when the Model Context Protocol (MCP) Authorization Interest Group consolidated its channels. The old channels are archived read-only, and the work moved into `#auth-ig` on the MCP Contributors Discord.

`#auth-wg-tool-scopes` covered per-tool scope advertisement, step-up authorization and client-side scope accumulation. It continues as an `#auth-ig` thread.

`#auth-wg-fine-grained-authz` covered Rich Authorization Requests (RFC 9396), structured denials and remediation hints. Look for it in the `#auth-ig` SEP-2643 / fine-grained authorization thread.